**What limits the size of an MCP tool response in Claude Code, and can I raise it?**

The limit comes from the `MAX_MCP_OUTPUT_TOKENS` environment variable, the maximum number of tokens allowed in MCP tool responses. Its default is 25000.

```bash
export MAX_MCP_OUTPUT_TOKENS=40000
claude
```

Some tools follow a different rule for text. A tool that declares the `anthropic/maxResultSizeChars` annotation has its text content measured against that character limit instead of the token limit. Images are not exempt: image content from such a tool still falls under `MAX_MCP_OUTPUT_TOKENS`.

For tools without the annotation, a successful text result over 50,000 characters is saved to a file whatever value you give the variable.